**Q: I assumed that once we have recorded actuals for a part, rfq-to-quote can skip building the model. Right?**

That assumption is wrong. In the `rfq-to-quote` skill of the Claude for Manufacturing plugin, recorded actuals do not let a line skip step 7, the design step that builds an internal model of the part for estimating. The skill ranks actuals as rung 2, and it uses the model as the cross-check that tells the estimator whether those actuals are believable. Actuals marked `probable_standard` are specifically not believable enough to skip the model.

What does skip step 7 is a routing for the part's current revision, and even then the line stops at Gate 3 for the estimator's review.